A one-off question about data can be delegated to Claude, and the result includes more than a single conclusion. You receive an answer in plain English, a chart, and the query itself, all ready for review when you return. Claude Cowork lists this among its example tasks, where it is described as answering the ad-hoc data question.